# Worked Example: Finding Out Why a Managed Agents Deployment Is Paused

Suppose a developer who uses the Claude API's beta Deployments API suspects that one deployment has been paused and wants to know the cause.

**Step 1: list.** The developer starts from the collection path. With GET, that path lists deployments; the same path with POST would create a new one.

```
GET /v1/deployments
```

**Step 2: retrieve.** Next comes the single deployment, addressed by its `deployment_id`.

```
GET /v1/deployments/{deployment_id}
```

**Step 3: interpret the reason.** The type that explains a pause is `BetaManagedAgentsDeploymentPausedReason`. It is non-null exactly when `status` is `paused`, so a null reason means the deployment is not paused. A non-null reason takes one of two forms: `BetaManagedAgentsManualDeploymentPausedReason` for a manual reason, or `BetaManagedAgentsErrorDeploymentPausedReason` for an error reason. Assume the developer finds the error form.

**Step 4: identify the error.** When an error triggers an auto-pause, `BetaManagedAgentsDeploymentPausedReasonErrorObject` describes that error. It has 14 variants, among them environment archived, agent archived and environment not found. In this example the variant is `BetaManagedAgentsAgentArchivedDeploymentPausedReasonErrorObject`, the agent-archived case. The error object matches the failed run's `error.type`, so the developer can connect the pause with the run that failed.

**Step 5: update if needed.** Should the deployment need changes, the update endpoint reuses the path from step 2 with a different method.

```
POST /v1/deployments/{deployment_id}
```